Jonas maintains a setup script for his team that clones the Model Context Protocol (MCP) inspection tool from the `main` branch of `modelcontextprotocol/inspector`. He has heard a rewrite is coming and wonders whether the version he relies on will stay where his script expects it.

The plan is to move it. The scope of the MCP Inspector V2 Working Group, which is building the redesigned Inspector V2, includes deprecating the existing MCP Inspector on `main` and migrating it to a `v1.x` maintenance branch. The charter adopted on 2026-04-11 listed this migration with the status Planning, owned by the WG Leads, so it had not happened as of that date. Once the move is done, the existing Inspector will be on `v1.x` and officially deprecated, and Jonas's script will need to point to that branch to keep using it.